Nadia runs financial planning at a mid-sized furniture company. Her team keeps its numbers in a Pigment workspace, and she would like to ask questions about them, and set up new planning pieces, by typing ordinary sentences to Claude.

The Claude marketplace lists a plugin called Pigment for this. Its listing describes it as a way to "Analyze business data and build planning models in your Pigment workspace." It handles both halves of what Nadia wants: analyzing business data, and building custom Pigment models, metrics and boards, all through natural language.

To get it, she opens the Pigment page in the Claude marketplace, at claude.com/marketplace/plugins/pigment, and selects Add to Claude, which opens in a new tab.